An organization can keep Code Mode off in Claude Code by deploying a `0` in managed settings, but a managed `1` doesn't enable it. With that `1` present, a shell-exported `1` is ignored, and each person has to add a `1` to user settings. Enabling otherwise works from a `--settings` file, user settings, or the shell, never from project or local files, and a `0` in any of those three enabling places also blocks it. The variable involved is `CLAUDE_CODE_EXPERIMENTAL_CODE_MODE`.